The order of events inside `initial_events` matters for a generally worded outcome in Claude Managed Agents (beta). `initial_events` is the array that seeds a session at creation, and an outcome is a goal graded against a rubric. When the outcome says something like "fixes the reported bug", the agent needs the bug report too. Place both events in a single array:

1. `user.message`, containing the bug report.
2. `user.define_outcome`, containing the description and rubric.

This pairing is the exception; an outcome that carries its own input needs no message.